**Q: When would anyone pick `inline` keys for Claude Workload Identity Federation? Seems like extra work.**

It is extra work, and three situations call for it: an air-gapped environment, a self-managed Kubernetes cluster whose issuer URL is cluster-internal, and a team that wants explicit control over key rotation. With `jwks.type` set to `inline`, you register the identity provider's public keys on the issuer yourself, and Anthropic verifies JWT signatures without making any outbound request.

The cost is that nothing refreshes those keys automatically. After the identity provider rotates its signing keys, you must update the issuer with the new JWKS (key set), or all exchanges fail signature verification. If your provider serves a public OIDC discovery document, the default `discovery` mode fits. If only the JWKS is public, `explicit_url` does.